**Q: MCP server is "connected" in Claude Code but has zero tools. How do I debug that?**

A: That combination means the server started successfully but isn't returning a tool list. Take two steps in order.

First, run `/mcp`, the command that shows your servers and their connection status, and select **Reconnect**.

If the tool count stays at zero, launch Claude Code with MCP debugging:

```bash
claude --debug=mcp
```

Then read the server's stderr (its standard error output) in the debug log, which is at `~/.claude/debug/<session-id>.txt`. This case differs from a server that fails to start, which `/mcp` shows as failed.